An assistant secretary at a biotech company wants meeting records drafted in the style her directors already know. During setup she has no past records ready to share.

The board-minutes skill in the corporate-legal plugin, from Anthropic's claude-for-legal repository, requires seed minutes, meaning past examples that teach it the house format. The cold-start interview asks for 5–6 prior board or committee minutes, from closed meetings only, nothing currently active. If the company has both formats, it wants one full-board set and one committee set. Every future draft is built from the extracted structure, discussion depth and resolution language.

She can add them later with:

```
/corporate-legal:cold-start-interview --module board
```

If the minutes are still missing when she uses the board-minutes skill, it prompts her for them.